# Timeline: Dates Recorded in the privacy-legal Currency Watch

The privacy-legal plugin (Privacy Counsel Plugin) in Anthropic's claude-for-legal GitHub repository keeps a reference file called the Privacy Currency Watch. Its entries cover parts of privacy law that are most likely to have changed since model training. The dated ones are arranged here in order, each as the file reports it.

- **July 2023.** The EU-US DPF (Data Privacy Framework), listed under cross-border transfers, came into force. It is subject to Schrems III litigation, and the file says to verify that it is still valid before relying on it.
- **October 2023.** The UK-US Data Bridge came into force.
- **September 2024.** The Swiss-US DPF came into force. For any transfer that relies on an adequacy decision, the file directs readers to the EU Commission's current adequacy list.
- **March 2026.** FTC v. Humor Rainbow/OkCupid treated undisclosed sharing of user data with a third party for AI training as a §5 violation. The case is to be flagged in any review of a data processing agreement (DPA) or privacy policy that involves AI training pathways.
- **April 22, 2026.** This was the compliance deadline for the 2025 Amendments to COPPA, the children's online privacy rule at 16 CFR Part 312. The file warns that a plugin knowing only pre-2025 COPPA "looks competent while being stale" and names the FTC's COPPA rule page as the place to verify.
- **May 10, 2026.** The file itself, `references/currency-watch.md`, was last verified.

Every entry reflects the position as of May 2026, and the file asks that effective dates, thresholds and obligations be verified before anyone relies on them.